Once a Claude API conversation is running, its opening user message has to stay frozen for preserved `thinking` blocks to verify. Updates to environment details, instructions or the session date are appended as a message describing what changed, although a file or stored memory the user wouldn't expect Claude to trust belongs only in a `tool_result` block. Overwriting `messages[0]`, regenerating its header, or even moving text out of it produces `messages[0] (user) content[j] changed at char N` in `prefix_diff.py`. The kind is `blocks_modified` or `blocks_removed`, `sections` often includes `system`, and the pattern is `first_message_rewritten`.